The engineering lead at a property management firm keeps getting odd, one-off requests from staff, and her team cannot write a separate automation for each of them. She wants one thing, built once with the Claude API, that copes with whatever arrives.

An agent suits this kind of varied, unpredictable work. An agent is Claude given a goal and tools and left to decide how to combine them. Her team can create the agent once, check that it works reasonably well, and then deploy it against a wide range of problems.

She should plan for the downside before committing. The flexibility of an agent comes with trade-offs in reliability and cost, and completing tasks reliably and economically is often harder with agents. For any task whose exact steps her team already knows, a structured workflow is the right choice.